**Timeline: privacy deadlines in the `compliance-check` skill, shortest to longest**

In-house legal teams using the `compliance-check` skill from Anthropic's Legal Productivity Plugin (GitHub repository anthropics/knowledge-work-plugins) will find these time limits in its overview of the General Data Protection Regulation (GDPR) and the California Consumer Privacy Act / California Privacy Rights Act (CCPA/CPRA). The units vary, so hours, business days and calendar days should not be confused.

- **72 hours (GDPR).** The supervisory authority must be notified of a personal data breach within 72 hours of becoming aware of it.
- **10 business days (CCPA/CPRA).** Receipt of a consumer request must be acknowledged within this period.
- **30 days (GDPR).** Data subject requests must be answered. These are requests for access, rectification, erasure, portability, restriction and objection.
- **45 calendar days (CCPA/CPRA).** The substantive response to a consumer request is due.
- **A further 45 days (CCPA/CPRA).** The response period can be extended by this amount with notice.
- **A further 60 days (GDPR).** The 30-day period can be extended by this amount for complex requests.

One GDPR duty in the skill's list carries no number. If a breach presents high risk, the affected individuals must be notified "without undue delay".

These figures come with the skill's own warning. The command assists with legal workflows but does not provide legal advice, and its compliance assessments should be reviewed by qualified legal professionals. The skill adds: "Regulatory requirements change frequently; always verify current requirements with authoritative sources."